**Routing participant actions through a backend**

When a collaborative Zoom App's backend holds the shared state, each client has to enter the right room, report what its user does, and redraw when the server sends new state. The room name is the meeting UUID, and three Socket.io events carry the traffic: `join`, `action` and `state-update`.

```javascript
const socket = io('https://your-server.com');
const { meetingUUID } = await zoomSdk.getMeetingUUID();
socket.emit('join', { room: meetingUUID });
socket.emit('action', { type: 'vote', option: 'A' });
socket.on('state-update', (state) => renderApp(state));
```

The Collaborative Apps guide of the Zoom plugin, in Anthropic's knowledge-work-plugins repository, calls this arrangement server relay.